Since Claude asked for the flight to be scheduled, a hot-air balloon company's developer reasons that the booking outcome belongs on Claude's side of the conversation. The draft code files it as an assistant message and throws away the reply that made the request.

Both choices need reversing in the Claude Messages API. A `tool_result` block, which holds the output of the function the app ran, is sent under the `user` role. The assistant's previous response, the one containing the `tool_use` block with Claude's call, stays in the list just before it so that Claude has the full history. In the Python SDK, the entries after the customer's original message look like this:

```python
{"role": "assistant", "content": response.content},
{
    "role": "user",
    "content": [
        {"type": "tool_result", "tool_use_id": tool_use.id, "content": json.dumps(result)}
    ],
},
```

The `tool_use_id` must equal the `id` of that `tool_use` block.